**Q: How do I get skills into Claude Code, and share them with my team?**

Skills are folders of instructions, scripts, and resources that extend Claude Code with your team's expertise and workflows. There are two ways to install them. You can use plugins from the `anthropics/skills` marketplace, or you can install manually by adding skills to this directory:

```
~/.claude/skills
```

Either way, Claude loads a skill automatically when it is relevant. To share skills with teammates, use version control. If you're building custom agents, the Claude Agent SDK provides the same Agent Skills support.